Under progressive disclosure, the approach Agent Skills use to organize content, `SKILL.md` acts as an overview that sends Claude to detailed materials only as they are needed. It plays the part that a table of contents plays in an onboarding guide. The approach comes with a size guideline: for optimal performance, the body of `SKILL.md` stays under 500 lines. Once the body approaches that limit, the author splits content into separate files and lets `SKILL.md` point to them.